# Worked example: reading a `client_tool_results` value

A team uses the Anthropic Terraform provider (`anthropics/anthropic`, public beta) to inspect an existing Claude Managed Agents agent. The `anthropic_beta_agent` data source requires the agent's `agent_id`, and its `tools` attribute is read-only.

```hcl
variable "agent_id" {
  type = string
}

data "anthropic_beta_agent" "example" {
  agent_id = var.agent_id
}

output "agent_tools" {
  value = data.anthropic_beta_agent.example.tools
}
```

The team wants to know which custom tools' results can supply URLs to the agent's web_fetch tool. That is reported at `tools.agent_toolset_20260401.configs.web_fetch.url_sources.client_tool_results`.

If that attribute is null, it was not set, and the results of every custom tool contribute URLs that may be fetched. Otherwise the team looks at its nested attributes, which are `all`, `except`, `none` and `only`, the same four that the neighboring `server_tool_results` block has.

Suppose the `only` attribute holds this value, where `lookup_docs` is a hypothetical custom tool:

```hcl
only = {
  tools = [
    { name = "lookup_docs" }
  ]
}
```

The `only.tools` list names the tools whose results contribute, so URLs in the results of `lookup_docs` may be fetched. The list has one entry, which fits the permitted range of 1 to 128 entries with a different name in each. An empty list is rejected there; allowing no tool's results is expressed with "none".

Each entry contains a single String, `name`. It is compared exactly, with upper and lower case letters treated as different, so this entry would not match a tool called `Lookup_Docs`.